**My agent pulls in huge tool results. Do those count against a task budget, or only the text that Claude writes?**

They count. A task budget, as launched in beta on Claude Opus 4.7 on April 16, 2026, was a token budget for a full agentic loop: thinking, tool calls, tool results, and output all fell within it. Large tool results therefore belong in your sizing.

The budget was advisory. Claude Opus 4.7 saw a running countdown and used it to prioritize work and finish gracefully as the budget was consumed. To use the beta, requests included this beta header value:

```
task-budgets-2026-03-13
```